# Worked example: an MCP client steps up from read to write

This example follows the Model Context Protocol (MCP) authorization specification, version 2026-07-28, over an HTTP-based transport. An MCP client acting for a user requested one scope (a named permission) earlier, an illustrative `files:read`. It now sends a request that writes a file, and the MCP server answers:

```http
HTTP/1.1 403 Forbidden
WWW-Authenticate: Bearer error="insufficient_scope",
                         scope="files:write",
                         resource_metadata="https://mcp.example.com/.well-known/oauth-protected-resource",
                         error_description="File write permission required for this operation"
```

The client runs the four-step step-up authorization flow to obtain a token with more scopes.

**Step 1, parse.** The details sit in the `WWW-Authenticate` header here: the error is `insufficient_scope` and the challenged scope is `files:write`. The other place a client reads error information from is the authorization server's response.

**Step 2, determine scopes.** The client merges the set it requested previously with the set in the challenge:

```
previous:  files:read
challenge: files:write
union:     files:read files:write
```

The server listed only what this one operation needs, as a per-operation challenge under RFC 6750 Section 3.1, and it is not required to repeat scopes that were already granted. Taking the union is what keeps `files:read` in the new request.

**Step 3, re-authorize.** The client starts authorization again, asking for `files:read files:write`.

**Step 4, retry.** With the new access token in the `Authorization: Bearer` header, the client resends the write request. A few retries are the most it makes. Should the request keep failing after those, the client stops and treats the result as a permanent authorization failure.